**Q: Exact commands to list and export Claude Office add-in data, Mac and Windows?**

The claude-for-msft-365-install plugin has one script per platform. With no arguments, each script lists what it found, and naming an output folder makes it export. On macOS:

```bash
./scripts/export-addin-data.sh                       # macOS: list
(umask 077; ./scripts/export-addin-data.sh --out ~/claude-export)
```

On Windows, in PowerShell:

```powershell
.\scripts\export-addin-data.ps1                      # Windows: list
.\scripts\export-addin-data.ps1 -Out "$env:USERPROFILE\claude-export"
```

The output option is spelled `--out` on macOS and `-Out` on Windows. Both scripts are read only toward Office and write only to the folder you name. That folder will hold sign-in credentials and connector tokens as well as conversation text, so treat it as a secret.